Hearsay exceptions, character, propensity in sex-offense cases and privileges are the points on which California's Evidence Code departs materially from the Federal Rules of Evidence. Criminal law poses a three-way split among common-law rules, the Model Penal Code and state codes, with the California Penal Code's treatment of murder degrees, felony murder scope and consent defenses as an example. Both subjects are flagged as common divergence areas for bar questions by `bar-prep-questions`, a skill in the Law Student plugin of Anthropic's claude-for-legal GitHub repository.